**I've got `BetaLocalFilesystemMemoryTool` imported in Python but I'm lost on the wiring. Where does the object go, and how do I get Claude's final answer?**

Pass the instance in the `tools` list of the tool runner, the Python SDK surface that handles the tool-use loop for you, then call `until_done()`:

```python
import anthropic
from anthropic.tools import BetaLocalFilesystemMemoryTool

client = anthropic.Anthropic()
memory = BetaLocalFilesystemMemoryTool(base_path="./memory")

runner = client.beta.messages.tool_runner(
    model="claude-opus-5-6",
    max_tokens=1024,
    messages=[{"role": "user", "content": "Remember that our releases go out on Tuesdays."}],
    tools=[memory],
)

final_message = runner.until_done()
print(final_message.content)
```

The class comes from `anthropic.tools` and backs Claude's memory tool with the local filesystem, at the `base_path` you give it. `final_message` holds the reply once the loop finishes. The runner is under `client.beta`, but the memory tool requires no beta header.